Before attaching a cache marker to a tool defined inside a Claude API message, ask whether the tool is deferred. If its `definition` contains `defer_loading: true`, which is allowed for tools added by value, the marker is left off. If it does not, pick one of two spots, the enclosing `tool_addition` block or the definition itself, and do not use both. The marker in question is `cache_control`, and these rules come with the `inline-tools-2026-09-15` beta, which lets an appended `role: "system"` message define tools.